**Sending effort when a gateway renames the model**

An LLM gateway or third-party provider may expose a model under its own identifier, and Claude Code may then fail to recognize that the model supports the effort parameter. You can have Claude Code attach effort to all requests regardless of whether it knows the ID. Claude Opus 4.1, Claude Sonnet 4.5, Claude Haiku 4.5 and older models refuse the parameter at the API, so they are still left out to avoid failed requests. The switch is `CLAUDE_CODE_ALWAYS_ENABLE_EFFORT` with the value `1`:

```json
{
  "env": {
    "CLAUDE_CODE_ALWAYS_ENABLE_EFFORT": "1"
  }
}
```